# How to Start and Cancel a Loop with the Ralph Loop Plugin

The Ralph Loop plugin for Claude Code repeats one prompt until a task is finished. It has two commands, one to start a loop and one to cancel it.

**Step 1: Learn the syntax.** `/ralph-loop` starts a loop in the current session:

```bash
/ralph-loop "<prompt>" --max-iterations <n> --completion-promise "<text>"
```

The option `--max-iterations <n>` stops the loop after N iterations, and its default is unlimited. The option `--completion-promise <text>` sets the completion promise, which is the phrase that signals completion.

**Step 2: Name the promise in the prompt and in the option.** The quick-start example in the plugin's README does both:

```bash
/ralph-loop "Build a REST API for todos. Requirements: CRUD operations, input validation, tests. Output <promise>COMPLETE</promise> when done." --completion-promise "COMPLETE" --max-iterations 50
```

By the README's account, Claude then implements the API iteratively, runs the tests, sees the failures and fixes bugs from the test output. It outputs the completion promise once all requirements are met.

**Step 3: Use one phrase only.** `--completion-promise` works by exact string matching. It cannot serve several completion conditions, such as "SUCCESS" versus "BLOCKED". For that reason the README says always to rely on `--max-iterations` as the primary safety mechanism.

**Step 4: Cancel when needed.** To end the active Ralph loop, run:

```bash
/cancel-ralph
```